**Worked example: a token that Zoom Phone accepts and Zoom Contact Center rejects**

Suppose a developer reports that one bearer token calls Zoom Phone endpoints successfully, but Zoom Contact Center endpoints answer with 401 and an invalid token message. The Zoom plugin, a partner-built Claude plugin in Anthropic's knowledge-work-plugins repository, lists this as a common ask in its Contact Center forum-questions reference. The case can be worked through in the following order.

**Step 1: gather the routing facts.** The reference says to ask five questions first. The surface could be a Contact Center app in the Zoom client, a web SDK/campaign embed, Smart Embed or a REST API workflow, and this developer says it is a REST API workflow. The runtime question covers web, Android or iOS and the exact SDK version. The resource target means the queue, flow or engagement IDs and the expected channel (`voice`, `video`, `chat`, callback). Failure proof consists of the exact endpoint or event, the full response code and message, and one representative payload. Auth context covers app type, scopes, token owner and Contact Center admin role.

**Step 2: inspect the token.** The developer points out that the Contact Center scopes are set in the app configuration. The reference asks for more than that, advising confirmation that the scopes are on the active token itself.

**Step 3: check the requester.** The requester should hold Contact Center admin permissions in the target account.

**Step 4: look for drift.** Owner or admin reassignment can break behavior, so the developer confirms that the account context has not drifted.

**Step 5: regenerate.** If any of these checks leads to a scope or role change, the developer regenerates the token, which the reference advises after any such change.